**Comparison: `config.txt` settings and SDK fields in the Zoom Linux bot demo**

The Linux Meeting SDK guide in the Zoom plugin for Claude shows a bot's settings in two places: the demo's `config.txt` file and the C++ structs handed to the SDK. Three names appear in both.

| `config.txt` key | Matching use in the example code |
|---|---|
| `token` | `param.jwt_token = token.c_str();` |
| `meeting_number` | `params.meetingNumber = std::stoull(meeting_number);` |
| `meeting_password` | `params.psw = meeting_password.c_str();` |

The token is the JWT and belongs to authentication. That code includes `auth_service_interface.h`, obtains an `IAuthService` from `CreateAuthService(&m_pAuthService)`, registers a listener through `SetEvent`, stores the JWT in the `jwt_token` field of an `AuthContext` and calls `SDKAuth(param)`. When authentication succeeds, the example's completion callback starts `JoinMeeting()`.

The meeting number and password belong to joining. A bot that joins without logging in sets `JoinParam.userType` to `SDK_UT_WITHOUT_LOGIN` and fills the `JoinParam4WithoutLogin` struct found at `joinParam.param.withoutloginuserJoin`. The number is a quoted string in the file, and the code converts it with `std::stoull`.

Some settings sit on one side only. The file also carries `recording_token` and four flags valued "true" or "false": `GetVideoRawData`, `GetAudioRawData`, `SendVideoRawData` and `SendAudioRawData`. The join struct has three fields that the example sets directly in code: `userName` is "BotUser", and `isVideoOff` and `isAudioOff` are both `false`.